# Self-quiz: keys and commands in everyday Claude Code sessions

Each answer follows Claude Code 2.1.325, dated November 13, 2026.

**1. Your organization's policy blocks a request. Which two commands let you continue?**
Either run `/rewind` and change the message, or run `/clear`. The release added a line under the error that names both routes.

**2. A background MCP task asks a question and you press Esc. What does the MCP server receive?**
Nothing. Esc was changed to mean "answer later", and the question waits in `/tasks`.

**3. You run `/teleport` while Remote Control is connected, and the connection drops. Why?**
The release changed `/teleport` and `/resume` to disconnect first when the connected session has a share link, and also when Claude Code can't check for one. Running `/remote-control` restores the connection.

**4. The VS Code extension shows a suggested next prompt. How do you take it, and how do you turn the feature off?**
Tab accepts the suggestion. Setting `promptSuggestionEnabled: false` in Claude Code's settings.json turns suggestions off. The release added them to VS Code wherever the terminal shows them.

**5. Is Claude's scratchpad folder a safe home for a report you need next week?**
No. The scratchpad folder is temporary and can be cleared. Version 2.1.325 changed the instructions Claude Code gives Claude so that files you'll want are to be kept outside it.